The SQL Dialect notes for Snowflake in the `data-context-extractor` example skill (the `data` plugin, anthropics/knowledge-work-plugins) cover how to name tables and columns. Tables are referenced as database.schema.table, written `SHOPCO_DW.SCHEMA.TABLE` for the fictional ShopCo. Case-sensitive names go in double quotes, as in `"Column_Name"`. Columns are dropped from a result with this form:

```sql
SELECT * EXCLUDE (column_to_exclude)
```